**Troubleshooting: workload authorization grants for Claude Managed Agents**

Workload authorization grants (beta, by request) are short-lived JWTs that Anthropic sends to your OAuth authorization server so that an agent in Claude Managed Agents can get an access token for your MCP server. These entries cover setup problems.

**No token request reaches your authorization server.** Start with the MCP server's prerequisites: MCP authorization implemented, the streamable HTTP transport, and a public `https` URL on the default port. Then look at discovery. Anthropic locates the token endpoint through the metadata defined by MCP authorization, and with several authorization servers in the protected resource metadata it uses only the first.

**The issuer or audience check fails on a real grant.** The two issuer URLs may be swapped in your configuration. The customer issuer is an Anthropic URL for the organization running the agents, and it is compared with `iss`. Your server's issuer identifies your authorization server, and it is compared with `aud`. That match is exact, with `aud` either a string or a one-item array. The `typ` header must also read `oauth-wag+jwt`.

**The time check fails on a fresh grant.** The required test is that now lies between `nbf` and `exp`. A server that additionally checks `iat`, the signing time, should tolerate a few seconds of clock skew. A second submission of an accepted grant is supposed to fail, because its `jti` has already been used.

**Tokens from Claude Tag are rejected.** This is expected, since their format differs and they do not pass these checks. Claude Tag has its own setup, described in "Connect an authorization server" at https://claude.com/docs/claude-tag/admins/federated-access/authorization-server.